**Before editing a saved dynamic workflow script in Claude Code**

If you plan to change a saved dynamic workflow script by hand, first load Claude Code's reference on script writing, which includes worked examples, quality patterns, resume behavior and the script API. You don't usually need to do this when Claude writes the script, because Claude normally loads the reference itself beforehand. The skill is `/workflow-authoring`, present on v2.1.248 or later when dynamic workflows are enabled.

```
/workflow-authoring
```